**We run several MCP server instances behind a load balancer. The task ID is already in the JSON body, so isn't repeating it in a header redundant?**

It serves a real purpose. In the MCP Tasks Extension proposal SEP-2663 (created 2026-04-27), a task is an asynchronous handle that a server returns for a `tools/call` request, and its state is held by a server instance. Putting the task ID in the `Mcp-Name` header lets load balancers and other transport intermediaries send later requests for that task to the instance holding its state. That routing is typically required for correctness. For this reason, over Streamable HTTP the client MUST set `Mcp-Name` to `params.taskId` on `tasks/get`, `tasks/update`, and `tasks/cancel`.